**Do I have to repeat my formatting preferences to Claude Duet every time, or does it learn?**

Claude Duet has memory, so this proactive agent can become more tailored to you as you give it feedback and direction. Three kinds of input are worth giving:

- **Visuals.** When you want to grasp something quickly, request a timeline or a chart.
- **Format.** If you like the way a reply is organized, ask Claude Duet to use that format from now on.
- **Priorities.** Tell it what's urgent, explain why, and mention what can wait.

For example, after a reply whose layout suits you, you could write: "I like how this is organized. Use this format from now on."